A language school's placement test has `claude-opus-5-6` grade questions with one letter each. Its developer budgeted one output token per call, and the Messages API reports more:

```json
{
  "content": [
    {"type": "thinking", "thinking": "", "signature": "EosnCkYICxIMMb3LzNrMu..."},
    {"type": "text", "text": "C"}
  ],
  "usage": {"input_tokens": 95, "output_tokens": 31}
}
```

A blank `thinking` field doesn't mean that no thinking happened. The field is empty whenever the request doesn't ask for a summary of the thinking, and the thinking is billed as output regardless. That is how this sample response, trimmed to two fields, reaches 31 output tokens for the single letter `C`.

The lever for spending fewer tokens is a lower effort level. Cutting `max_tokens` to `1` isn't a substitute, since thinking counts toward that limit and the response might then have no `text` block.